In the Claude API's text editor tool (`str_replace_based_edit_tool`), `str_replace` substitutes new text for old text, and it requires an exact match for the text being replaced. The application that runs the command has two acceptable outcomes. It either ensures that the old text occurs exactly once in the file, or it sends Claude an appropriate error message. Holding replacements to one location avoids unintended edits.